The pricing page for a florist's delivery software says nothing about letting other programs talk to it, so he assumes it can't. The discovery file of the build-connector skill in Anthropic's Small Business plugin notes that most modern SaaS has an API even when the pricing page doesn't mention it. To find one, Claude first uses WebFetch on `docs.<vendor>.com` or `developer.<vendor>.com`, since most vendors publish API docs at one of these. If neither resolves, Claude searches the vendor's support knowledge base for "API" and checks the owner's account settings for an API key section, which proves an API exists even when undocumented. The vendor's community forum comes last, because an API often surfaces there before it is officially documented. Any API found is context only, never something to hand-build against.